# Questions and answers: Claude Code options that apply only to certain setups

**Our Linux image keeps bubblewrap and socat in custom locations. Can Claude Code use them?**
Yes, from version 2.1.133 (May 7, 2026). That release added two sandbox settings, `sandbox.bwrapPath` for the bubblewrap binary and `sandbox.socatPath` for the socat binary. Both are managed settings, and they apply to Linux and WSL.

**Which installations does `CLAUDE_CODE_PACKAGE_MANAGER_AUTO_UPDATE` cover?**
Those made with Homebrew or WinGet. Version 2.1.129 (May 6, 2026) introduced the variable. When it was set on such an installation, Claude Code launched the upgrade command in the background and asked the user to restart.

**Some engineers run Claude Code inside Emacs `eat`. Is there an option for them?**
Auto-detection of synchronized output misses some terminals, and `eat` is an example. Setting `CLAUDE_CODE_FORCE_SYNC_OUTPUT=1`, also new in 2.1.129, forces synchronized output on.

**Our internal tool passes `managedSettings` through the SDK. How do they become part of the policy merge?**
An administrator opts them in. SDK `managedSettings` are the parent tier, and 2.1.133 added the admin-tier key `parentSettingsBehavior` for this purpose. Its accepted values are `'first-wins'` and `'merge'`.

**Which of these are settings and which are environment variables?**
The two sandbox paths are managed settings and `parentSettingsBehavior` is an admin-tier key. The auto-update option and the synchronized output option are environment variables.

**What single version covers all four?**
Version 2.1.133 or later. Confirm it with `claude --version`.